**Q: Separate databases, keys, and workers for each self-hosted Claude Managed Agents deployment: done. Anything left?**

Yes, the external services that the deployments use. Separation has to hold there too.

If you configured a secret manager, keep each deployment's secrets apart in it. If model calls go through a model gateway, give each deployment its own value for a header such as `x-tenant-id`, set under `inference.headers`, so that the gateway can tell which deployment sent a call. With single sign-on, give each deployment `audiences` entries that no other deployment lists, so that it refuses the other deployments' tokens. Each step applies only if your deployments use that service.